OTLP telemetry exporters in Claude Code are an exception to restart-free mTLS (mutual TLS) rotation. Claude Code keeps the client certificate that the exporters loaded at first use. API requests can pick up a replaced certificate and key in a running session, but for the rotated certificate to reach your telemetry collector, you have to restart Claude Code.